# Design note: readable advice in a two-tier agent

**Context.** Our agent uses the Claude API advisor tool (beta `advisor-tool-2026-03-01`). The executor is the request's `model`, and the advisor is the `model` in the tool definition. Routine tasks run on `claude-haiku-5-5` or `claude-sonnet-5`, and hard tasks run on `claude-fable-5-1`. While tuning prompts, we want to read what the advisor says.

**What makes advice readable.** The `advisor_tool_result` block exposes advice only when its `content` has type `advisor_result`, which holds `text` and `stop_reason`. Claude Opus 4.8 is a plaintext advisor of this kind. Encrypting advisors return `advisor_redacted_result` instead.

**Routine tier.** Both executors accept fifteen advisors: `claude-mythos-5-2`, `claude-fable-5-2`, `claude-mythos-5-1`, `claude-fable-5-1`, `claude-mythos-5`, `claude-fable-5`, `claude-opus-5-6`, `claude-sonnet-5-6`, `claude-opus-5-5`, `claude-opus-5`, `claude-opus-4-8`, `claude-opus-4-7`, `claude-sonnet-5-5`, `claude-sonnet-5` and `claude-haiku-5-5`. We ruled out `claude-opus-4-6` and `claude-sonnet-4-6`, which are invalid for them. We chose `claude-opus-4-8`, which is both permitted and readable:

```json
{
  "type": "advisor_20260301",
  "name": "advisor",
  "model": "claude-opus-4-8"
}
```

**Hard tier.** That definition cannot be reused. A `claude-fable-5-1` executor, like `claude-mythos-5-1`, is limited to `claude-fable-5-1`, `claude-mythos-5-1`, `claude-fable-5-2` and `claude-mythos-5-2`. All four encrypt their output, so this tier has no readable advice. We selected `claude-fable-5-2`.

**Consequences.** Each tier keeps its own tool definition. The tuning dashboard prints `text` for routine-tier consultations. For hard-tier consultations it records `stop_reason`, which both success shapes carry, and we judge the advice by the executor's final output.